A travel company's itinerary builder splits work among several agents: one looks at flights, another at hotels, a third drafts the plan. One run took unusually long, and the developer wants to see at a glance who was active when, without scrolling through the whole conversation.

The timeline minimap fits this need. It is part of the Claude Console's session viewer for Claude Managed Agents (beta on the Claude API and Claude Platform on AWS; the viewer is open to Developers and Admins). The minimap is a zoomable overview of a session's activity over time, and in a multiagent session each thread gets its own lane.

After opening the run from `platform.claude.com/sessions`, the developer zooms in on the slow stretch. Selecting a lane switches the view to that thread. Selecting a mark jumps to the event that the mark represents.